# Code review: a cost tracker that misses the advisor

**Context.** This Python helper records usage for Messages API requests that use the beta advisor tool, where a `claude-haiku-5-5` executor consults a `claude-opus-5-6` advisor mid-generation. The request sets a top-level `max_tokens=4096`. Here `usage` is the response's usage object as a dictionary.

```python
def summarize(usage):
    return {
        "prompt_size": usage["input_tokens"],
        "all_output": usage["output_tokens"],
    }
```

**Comment 1: `all_output` leaves out the advisor.** Top-level `usage` counts executor tokens only. Advisor tokens have their own rate and are kept out of those totals.

**Comment 2: `prompt_size` is mislabeled.** Top-level `input_tokens`, like `output_tokens` and `cache_read_input_tokens`, is a sum over all executor iterations. Since each iteration sends the lengthening conversation again, the figure overshoots the size of any individual prompt.

Suggested replacement, built on the per-iteration breakdown:

```python
def output_by_role(usage):
    totals = {"executor": 0, "advisor": 0}
    for item in usage["iterations"]:
        role = "advisor" if item["type"] == "advisor_message" else "executor"
        totals[role] += item["output_tokens"]
    return totals
```

Input and cache fields can be split the same way.

**Comment 3: 4096 is not a ceiling on the advisor.** The top-level `max_tokens` limits what the executor writes and has no effect on the advisor's sub-inference. If you want a cap on advice, put `max_tokens` on the advisor tool definition. A task budget applied to the executor won't help either, because advisor tokens aren't deducted from it.

**Comment 4: don't assume one service tier for both models.** Priority Tier is evaluated per model. A commitment that covers the executor does not cover the advisor, whose calls get Priority Tier only when the organization holds a commitment on the advisor model too.